**Q: Someone told me MCP servers bundled in Claude Code plugins are stdio-only and can't see my environment variables. True?**

Both claims are wrong. A plugin-provided MCP (Model Context Protocol) server has access to the same environment variables as a server you configure manually in Claude Code. A bundled stdio server's configuration can include an entry such as this:

```json
"env": {
  "DB_URL": "${DB_URL}"
}
```

Plugin servers also aren't limited to one transport, which is the way Claude Code communicates with the server. They support stdio, SSE, HTTP, and WebSocket. Transport support may vary by server, so confirm which transport the particular server you're bundling or installing actually offers.